Duplicates are dropped before any type dispatch happens when Go code follows live events after reconnecting to a Claude Managed Agents session. A known ID triggers `continue`, while an unknown one is written into the map so that it is recognized from then on.

```go
event := stream.Current()
if _, seen := seenEventIDs[event.ID]; seen {
    continue
}
seenEventIDs[event.ID] = struct{}{}
```

Only then does the event reach the `event.AsAny().(type)` switch, and `stream.Err()` is examined once iteration ends. These lines open the body of the tail loop, `for stream.Next()`, where `seenEventIDs` starts out holding the IDs of past events.